# Decision Guide: Where Is a Claude Skill Failing?

A Claude skill can fail at upload, at loading, at a tool call or in overall performance. These questions, built on the troubleshooting chapter of Anthropic's "The Complete Guide to Building Skills for Claude," lead to a first check for each case.

**Does the upload report "Invalid frontmatter"?**
If so, the YAML block in SKILL.md has a formatting issue. Look for missing `---` delimiters or an unclosed quote, and compare the block with the guide's correct form:

```yaml
---
name: my-skill
description: Does things
---
```

**Does the skill upload but never load automatically?**
Put a question to Claude: "When would you use the [skill name] skill?" The guide says that Claude will quote the skill's description back, which shows the author what is missing and needs adjusting.

**Does the skill load while its MCP calls fail?**
An MCP server connects Claude to an outside service. Check in Claude.ai that Settings > Extensions > [Your Service] shows "Connected," then confirm that API keys are valid and unexpired, that proper permissions or scopes are granted and that OAuth tokens are refreshed. To locate the fault, bypass the skill with a direct request such as "Use [Service] MCP to fetch my projects." Should that request also fail, the MCP is the problem, not the skill.

**Does the skill seem slow, or have responses degraded?**
Suspect a large context issue. The guide's candidates are oversized skill content, too many skills enabled at once, and loading all content instead of using progressive disclosure. Count the active skills: having more than 20–50 enabled simultaneously calls for evaluation, and the guide recommends enabling them selectively and considering skill "packs" for related capabilities.